**Q: I'm new to porting. How did the run1-toml rulebook in Anthropic's migration kit say to handle Python basics like dicts, None and ints?**

The rulebook for toml 0.10.2, in anthropics/code-migration-kit-with-claude-code, fixes these Python-to-TypeScript mappings:

- `dict` becomes `Record<string, TomlValue>` as a plain object. JS preserves insertion order, so ordered.py's OrderedDict variant is a no-op shim, still ported 1:1 with a comment.
- `None` in data becomes `null`, never `undefined`.
- An optional parameter `=None` becomes `param?: T`.
- `int` and `float` both become `number`. TOML ints beyond `Number.MAX_SAFE_INTEGER` are translated as `number` with a `TODO(port)` marker.
- `isinstance(x, T)` chains become `typeof` / `instanceof` narrowing in the same order.